**Swapping the calculator demo for real tools**

After bootstrapping a Cloudflare Workers MCP (Model Context Protocol) server from the `remote-mcp-authless` template, `src/index.ts` still holds a calculator example. Anthropic's `build-mcp-server` skill tells the developer to put their own tools in its place. Anyone who has used the skill's Express scaffold meets the same API here, since both scaffolds work with an identical `McpServer` instance, imported like this:

```typescript
import { McpServer } from "@modelcontextprotocol/sdk/server/mcp.js";
```

The method to call on that instance is `registerTool()`.